**In what order should I check status codes when a Claude OAuth PAR or token response isn't a normal OAuth error?**

The Claude Platform OAuth (beta) pushed authorization request (PAR) and token endpoints switch to another format, possibly not JSON, on rate limiting, an outage, an unknown `grant_type`, or a parameter that's too long. When a response has no string `error`, take the first rule that fits:

1. The request was a refresh: use refresh-failure handling, whatever the status.
2. `501`: Anthropic has turned the endpoint off, so don't retry.
3. `429` or `5xx`: retry with backoff.
4. Any other status: treat it as a fault in your request.

Order matters. `501` is itself a `5xx` status, so testing the range first would retry a disabled endpoint.